**Choosing an advisor model for a single Claude Code session**

January 2027 is when Claude Code's server-side advisor tool, already deprecated, starts turning off. Until then, a user can switch it on for the current session and pick its model at launch, overriding whatever the `advisorModel` setting says. The launch option that does this is `--advisor <model>`, for example `claude --advisor opus`. Accepted values are a full model ID or one of three aliases: `opus`, `sonnet` and `fable`. The last of these works only for users who have Fable access.